**Review questions: Claude facts from the July 2024 RAG cookbook test set**

The Claude Cookbook's Retrieval Augmented Generation guide, published July 2, 2024, used the Claude documentation as its knowledge base and graded generated answers against reference answers. The questions below draw on that evaluation output, which dates from the Claude 3 era.

**How does a pretrained model differ from the Claude assistant?**
A pretrained model is not inherently good at following instructions or answering questions. RLHF, short for reinforcement learning from human feedback, was used to create the helpful and safe Claude assistant.

**A developer wants JSON with no introductory sentence. What technique did the evaluation describe?**
It described prefilling, which means supplying the opening of Claude's response. With `{` as the prefill, Claude 3-era models skip the preamble and output JSON directly, so the result is more concise and programs can parse it more easily.

**What does Anthropic's Evaluation tool offer a prompt author?**
It offers two key benefits. The author can find the edge cases where a prompt might falter, and can make sure that the prompt performs consistently across different test inputs.

**Which IPv6 range was listed for Anthropic?**
At the time of the guide, Anthropic's IPv6 address range was 2607:6bc0::/48. The generated answer to this question was identical to the reference.

In the recorded run, where Claude 3 Haiku generated and Claude 3.5 Sonnet judged, the Level 2 pipeline answered the prefill, Evaluation tool and IPv6 questions correctly. It failed a question on pretrained models, because its answer never mentioned RLHF.